**`allow_package_managers` in a Create Environment body**

`allow_package_managers` is a field of `limited` networking in the Claude API's beta Create Environment endpoint (`POST /v1/environments`). It permits outbound access to public package registries such as PyPI and npm beyond the domains in `allowed_hosts`, and it defaults to `false` on creation. It must be `true` whenever `packages` are specified under `limited` networking, as in this cloud environment body that installs pandas and numpy through pip:

```json
{
  "name": "python-data-analysis",
  "config": {
    "type": "cloud",
    "networking": {
      "type": "limited",
      "allow_package_managers": true,
      "allowed_hosts": ["api.example.com"]
    },
    "packages": {"pip": ["pandas", "numpy"]}
  },
  "description": "Python environment with data-analysis packages."
}
```